# Questions and Answers: Subscribing to Remote Video and Shares in the Zoom Video SDK

These answers reflect the Windows singleton-hierarchy guide in the Video SDK skill of the Zoom plugin, a partner-built plugin in `anthropics/knowledge-work-plugins`.

**Which tasks start at the root and which start at a user?**
The root `IZoomVideoSDK` leads to `IZoomVideoSDKVideoHelper` (start your camera), `IZoomVideoSDKAudioHelper` (mute a user), `IZoomVideoSDKChatHelper` (send chat) and `IZoomVideoSDKShareHelper` (start a screen share). An `IZoomVideoSDKUser` leads to `IZoomVideoSDKCanvas` for subscribing to video and `IZoomVideoSDKRawDataPipe` for raw YUV frames.

**How do I show a participant's video?**
Call `GetVideoCanvas()` on the user to get an `IZoomVideoSDKCanvas*`, which the SDK renders. Attach a window handle with `subscribeWithView(hwnd, aspect, resolution)` and detach it with `unSubscribeWithView(hwnd)`. The canvas also has `setAspectMode(aspect)` and `setResolution(resolution)`.

**Does a remote screen share work the same way?**
It does not, and the guide labels the difference critical. The subscription goes through the `IZoomVideoSDKShareAction*` delivered to `onUserShareStatusChanged(pShareHelper, pUser, pShareAction)` on `IZoomVideoSDKDelegate`, and `user->GetShareCanvas()` is the wrong route. Inside the callback, with the share action named `action`:

```cpp
if (action->getShareStatus() == ZoomVideoSDKShareStatus_Start) {
    action->getShareCanvas()->subscribeWithView(hwnd, aspect);
}
```

**Can I get raw data from a share?**
Yes. The share action's `getSharePipe()` returns a raw data pipe that accepts `subscribe(resolution, delegate)`.

**What else does the share action report?**
It has `getShareType()`, `getShareSourceId()`, `isAnnotationPrivilegeEnabled()` and `getShareSourceContentSize()`, which returns `ZoomVideoSDKViewSize`. On Windows and Mac it also provides `getRemoteControlHelper()`.